**Get Slack Channel errors**

Get Slack Channel, the Claude API's beta endpoint for retrieving a Slack channel set up for Claude Tag, has four specific error codes, and all four come with HTTP status 403. The code is the value of `error.details.error_code` in the response body:

- `api_key_scope_missing`
- `claude_tag_writes_not_enabled`
- `compliance_configuration_restricted`
- `organization_level_scoped_api_key_required`

Like any method of the Claude API, the endpoint can also return the general HTTP errors.